A blanket row, in the `anthropic_rbac_role_permissions` data source of the Anthropic Terraform provider (public beta), is a permission whose `action` is `capability_access_all` or `capability_access_all_ga`. The provider's documentation attaches a warning to these rows. A consumer enumerating an RBAC role's per-feature grants should treat a blanket row as granting every product-feature entitlement it covers, "or it will under-report the role's effective access."